### Running Managed Agents through Amazon Bedrock from PHP

A PHP team that works with Claude through Amazon Bedrock and wants to use Claude Managed Agents there has to check its version of Anthropic's PHP SDK. Support for that combination was added on 2026-12-01. On the same date the SDK also learned one more API error code, `storage_not_ready`. Both features were published together as version 1.16.0 of anthropic-sdk-php.